**Benchmarking Claude Fable 5.2 against Claude Opus 5.6 and Claude Sonnet 5.6 with default settings. Is that an even comparison?**

Not on effort. The effort parameter steers how much a model thinks, and its Claude API default differs among the three: Claude Fable 5.2 starts at `high`, while Claude Opus 5.6 and Claude Sonnet 5.6 start at `medium`. Set effort explicitly if you want all three at the same level.

Thinking mode is consistent, since all three have adaptive thinking always on, meaning each model decides how much to think.

If you extend the benchmark to other Claude models, check whether each has a default effort value. A model without one does not support the effort parameter at all.